**`double_click` in the Claude API beta computer toolset**

`double_click` is a mouse action in the computer toolset of the Claude API's beta Messages reference. It double-clicks the left mouse button at the specified (x, y) pixel coordinate. If `coordinate` is omitted, the double-click happens at the current cursor position. A call to it is represented by `BetaComputerDoubleClickToolUseBlock`, whose `input` has the type `BetaComputerDoubleClickInput`.

```
BetaComputerDoubleClickToolUseBlock
  type: "tool_use"
  input: BetaComputerDoubleClickInput
  name: "double_click"
  toolset_name: "computer"
```